**Worked example: lowering a liability cap fallback**

A contracts team uses the commercial-legal plugin from Anthropic's claude-for-legal repository and wants its liability cap fallback moved from 12 months to 6 months. Re-running the full cold-start interview, which originally wrote the team's practice profile, is unnecessary, and so is hand-editing YAML. The user runs `/commercial-legal:customize`, which accepts a section name or a description of the change as its argument.

Liability caps are among the profile's playbook positions, the substantive contract stances that also include indemnity scope, IP ownership, data protection, termination, auto-renewal and price escalation. Each position has fallbacks recorded with it.

The skill prescribes this order for Claude:

1. Show the current value, 12 months.
2. Ask for the new value, 6 months.
3. Explain what changes downstream. The skill's sample wording is: "`/review` will now flag anything above 6 months as a deviation; existing deal-debrief entries stay as logged."
4. Confirm with the user.
5. Write the new value to the config.

Claude is told to handle one change at a time and not to re-ask the whole interview.

Two other sample changes in the skill differ at step 3. Adding an escalation approver means that any redline exceeding the user's own authority routes to that person, and `/escalation-flagger` includes them by default for the matching risk band. Shifting risk posture from middle to aggressive means more vendor-friendly positions are accepted without being flagged, and the bar for the `[review]` flag moves higher.